**Q: What did the Zoom plugin's review actually like about the native Win32 sample?**

The production review in the UI Integration Guide for Zoom Video SDK Windows (partner-built Zoom plugin, Anthropic's knowledge-work-plugins repository) credited ZoomVideoSDK.Win32 with implementing all 80+ delegate callbacks in ZoomSDKManager.cpp. It noted consistent null checks on SDK pointers, try/catch blocks on all SDK calls, and device enumeration through the proper SDK interfaces. The review also passed the sample's use of the Canvas API, in which the SDK renders the video, through `startVideoCanvasPreview` and `subscribeWithView`. For UTF-8 string conversion, it found `WideCharToMultiByte` used correctly.